A workspace that has accumulated memory stores for Claude Managed Agents (public beta) needs ways to look through and maintain them. One store can be fetched with `retrieve`, changed with `update`, removed with `delete` or retired with `archive`, which cannot be undone. To find the stores created within a certain period, `list` takes `created_at_gte` and `created_at_lte`. For bringing archived stores into the results, its filter is `include_archived`.